The ID `claude-sonnet-5-6` (Claude Sonnet 5.6) answers every Claude API request that describes Sonnet by an attribute rather than a version. "Newest sonnet" and "latest sonnet" resolve to it, and so does "cheapest sonnet", even though that phrase could be misread as a call for an earlier release. The rule extends to any other attribute phrasing for Sonnet. Older IDs such as `claude-sonnet-5-5`, `claude-sonnet-5` or `claude-sonnet-4-6` are chosen when the user states that version number.